**Sign-in works, then the remote Microsoft 365 connector in Claude Desktop on 3P says "Client application is not authorized for this resource". Why?**

That combination is what you see until Anthropic adds your organization to its allowlist. Anthropic keeps a list of tenant and client IDs that may call the hosted connector service. While your IDs are missing from it, sign-in succeeds but the connector returns that message.

Check whether someone has sent Anthropic your Directory (tenant) ID and the Application (client) ID of the desktop client app registered in your Entra tenant. If not, email them to your Anthropic representative or open a support ticket. Allowlisting typically takes two to three business days.